# Briefing: the guardrails in the Sentry triage quickstart

The Sentry triage quickstart (`managed-agents/sentry` in `anthropics/claude-quickstarts`) is set up through a guided Claude Code session and then runs as a scheduled Claude Managed Agent. Its `skill.md` sets boundaries at each stage.

**Before setup.** Claude confirms that `uv`, `ant` 2.0+, `jq` and Claude Code are installed. Authentication is one `ant auth login`, shared by the `ant` CLI and the SDK, or `ANTHROPIC_API_KEY` alone in `.env`.

**Choosing a target.** Claude uses the Sentry plugin's MCP tools to list accessible organizations and projects, asking the user to run `/mcp` and sign in when the plugin's server is unauthenticated. The user chooses; Claude is instructed not to infer a production project.

**Using Seer.** Seer provides root-cause analysis (RCA). Its result is treated as evidence-backed advice, not as permission to run Autofix or open a pull request. It can be unavailable for reasons unrelated to authentication: not enabled by the organization, not in the plan, no repository/code mappings, or an unsupported issue category. The agent makes one attempt per run and marks the rest **Model hypothesis**.

**Verifying the report.** The checklist confirms that searches stayed within the chosen org and project, that ranking is by users affected, that Seer status is stated, that every top issue says **Seer RCA** or **Model hypothesis**, and that no issue state, code or pull request changed.

**Leaving it on or off.** Claude asks before leaving the cron deployment active. To stop, `uv run python teardown.py` archives the deployment and everything in `claude-lock.json`, the vault's credential included, removes the deployment ID from `.env` and deletes the lockfile. Setup then starts from scratch. A teardown that fails partway can be re-run once the cause is fixed, and without teardown the schedule keeps running.